Giving Claude a file editor next to desktop control raises the input token count past the computer use overhead alone. On Claude 4.7 and later models, `text_editor_20250728` contributes 974 input tokens and the bash tool definition 325, separate from the roughly 4,500 tokens of `computer_toolset_20260801` with default members. Browser use works the same way: computer use, bash, text editor or custom tools combined with `browser_toolset_20260801` are each costed on their own.